Getting a Client ID and Client Secret for the Claude Office add-in on Vertex AI is a console task, since `gcloud` offers no command for it, although `gcloud` does enable the Vertex API:

```bash
gcloud services enable aiplatform.googleapis.com --project=<PROJECT_ID>
```

For the credentials, `/claude-for-msft-365-install:setup` sends the admin to this page with their project ID substituted:

```
https://console.cloud.google.com/apis/credentials?project=<PROJECT_ID>
```

From Create Credentials → OAuth client ID, the admin picks Web application and enters `https://pivot.claude.ai/auth/callback` as the authorized redirect URI. The resulting OAuth client is named `Claude for Office`.